**My Claude Code plugin list is long, and one I turned off seems to have vanished. Are there keyboard shortcuts for this screen?**

Your plugin is most likely still there. On the **Installed** tab of the `/plugin` panel in Claude Code, disabled plugins are gathered under a collapsed header at the bottom of the list. Favorites are the exception and aren't moved into that group.

The list responds to these keys:

- **Typing** filters the plugins by name or description.
- **Space** enables or disables the selected plugin.
- **f** marks the selected plugin as a favorite.
- **Enter** opens the plugin's details.

If you often toggle a particular plugin, press **f** on it so that disabling it doesn't tuck it under the collapsed header.